**After hiding deleted users in my Claude usage report, some pages come back shorter than `limit`. My script treats a short page as the end. Is that safe?**

It isn't. With `exclude_deleted_users` set to true on the Claude API's beta `GET /v1/organizations/analytics/usage` endpoint, a page may hold fewer than `limit` rows. Paginate with `has_more` and `next_page`, passing the `next_page` value as `page`.

The parameter defaults to false and requires `group_by[]=actor`. It omits rows whose `actor` is a `user_actor` with `deleted: true`. Rows for other actor types, and rows whose `actor` is null, are always kept.

```
GET /v1/organizations/analytics/usage?starting_at=2026-03-01T00:00:00Z&group_by[]=actor&exclude_deleted_users=true
```